**Q: Isn't /clear in Claude Code basically the same thing as /compact?**

They feel similar but behave very differently, according to Anthropic's April 15, 2026 session management guide. With `/compact`, the model summarizes the history. With `/clear`, you write down what matters and start clean. The guide's sample brief covers the goal, a constraint, the relevant files and a ruled-out approach:

"we're refactoring the auth middleware, the constraint is X, the files that matter are A and B, we've ruled out approach Y"

That takes more work than `/compact`, but the resulting context is what you decided was relevant. The guide suggests `/clear` for a genuinely new task, since it means zero context rot (performance degrading as context grows) and you control exactly what carries forward.